The returns-analysis skill in Anthropic's anthropics/financial-services repository includes a scenario analysis step that builds three scenarios for a private equity deal, labeled Bull, Base and Bear. For each one, the table shows revenue CAGR (compound annual growth rate), exit EBITDA margin, exit multiple, exit EBITDA, MOIC (multiple on invested capital) and IRR (internal rate of return).